# Worked Example: Buying a Domain with the MuuMuu Domain Plugin

Suppose that someone opening a small bakery wants a domain for its website and has added MuuMuu Domain from the Claude marketplace. The plugin is listed by GMO Pepabo, Inc., the company that operates the Muumuu Domain (ムームードメイン) registration service.

**Search.** The baker describes the names under consideration and asks which are available. The plugin lets users look for available domains through conversation with an AI, and its tools include `search-domains`.

**Price.** With a short list in hand, the baker asks what each name costs. Comparing prices is part of what the plugin supports, and its purchasing tools include `quote-domain-purchase`.

**Start the purchase.** The baker picks one name and asks to buy it. The tool list includes `purchase-domain`, but starting a purchase does not charge a card. The connector, meaning the plugin's link to the Muumuu Domain service, returns a secure checkout link instead.

**Pay.** The baker opens that link and completes checkout personally on muumuu-domain.com with 3-D Secure. GMO Pepabo's description states the consequence this way: "no card is charged from the conversation."

**Check the status.** A fourth tool, `get-domain-purchase-status`, rounds out the set for finding and buying domains.

The work in this example is split between two places. Searching, comparing prices and starting the purchase happen in the conversation with the AI. Payment, including the 3-D Secure step, happens on the Muumuu Domain site, and it is the baker who completes it there.